An app that needs to add or remove Zoom Rooms, edit a room's profile and settings, or change the Zoom Room account profile and account settings finds those APIs under one classic OAuth scope. The same scope is tied to changing the Zoom Rooms app version, operating room controls, configuring Zoom Room Controller Apps and deleting a Zoom Room user device. In the Zoom plugin's oauth skill, kept at partner-built/zoom-plugin in the anthropics/knowledge-work-plugins repository, the reference on classic scopes names it `room:write:admin` and summarizes it as "View and manage all users' Zoom Rooms information".